**Q: My IDE can't find `.effort()` on the Claude request builder in Java. Is my SDK missing something?**

Your SDK is fine: `MessageCreateParams.Builder` has no `.effort()` method. In the Claude Java SDK, effort is nested inside an `OutputConfig` object, imported from `com.anthropic.models.messages.OutputConfig`. You build that object with the level you want and hand it to `.outputConfig(...)`:

```java
import com.anthropic.models.messages.MessageCreateParams;
import com.anthropic.models.messages.OutputConfig;

MessageCreateParams params = MessageCreateParams.builder()
    .model("claude-opus-5-6")
    .maxTokens(16000L)
    .outputConfig(OutputConfig.builder()
        .effort(OutputConfig.Effort.HIGH)
        .build())
    .addUserMessage("What is 27 * 453?")
    .build();
```

On Claude Opus 5.6, effort controls thinking depth, and this request raises it from the default of `medium` to `high`.